A contractor left Viktor's design agency, and her laptop will never connect to the team's render server again. Viktor wonders whether the Claude process she left there will sit forever.

It won't, provided the server runs Linux or macOS. In a Claude Desktop SSH remote session, the Claude Code engine runs on the host and idles after finishing its work, keeping any credential that Claude Desktop passed. On a Linux or macOS host, an idle engine ends once 30 days pass without a connection from Claude Desktop to the remote server, the helper process on the host. This requires Claude Desktop 1.52386.0 or later.

If a month is too long and the render server runs Linux, an administrator can set a shorter time. Viktor can also end the engine's process on the host himself.